A marketer who builds Figma plugins and automated ad generation workflows without writing any code himself is the subject of an Anthropic article dated January 26, 2026. That marketer is Austin Lau, who works in growth marketing at Anthropic and used Claude Code for the work. The piece carries the title "How Anthropic's Growth Marketing team cut ad creation time from 30 minutes to 30 seconds with Claude Code."